Tomás maintains an operations dashboard that shows when each bulk Claude job began and when it will run out of time. His first version treated the time values as numbers of seconds, and every row shows a parsing error.

The Message Batches API in the Claude API reports times as text. In a Message Batch object, `created_at`, `expires_at`, `ended_at`, `cancel_initiated_at` and `archived_at` are RFC 3339 datetime strings, such as `"2024-08-20T18:37:24.100435Z"`. Tomás needs an RFC 3339 parser that accepts fractional seconds.

He also has to handle missing values. `created_at` and `expires_at` are always strings, and expiry falls 24 hours after creation. The other three can be null: `ended_at` is specified only once processing ends, `cancel_initiated_at` only if cancellation was initiated, and `archived_at` marks when results became unavailable.